**`client.organization().invites()` in the Anthropic Rust SDK**

Four methods for organization invites sit on this accessor, and `update` is not among them.

| Method | Request | Awaited type |
| --- | --- | --- |
| `create(InviteCreateParams)` | `POST /v1/organizations/invites` | `OrganizationInvite` |
| `retrieve(InviteRetrieveParams)` | `GET /v1/organizations/invites/{invite_id}` | `OrganizationInvite` |
| `list(InviteListParams)` | `GET /v1/organizations/invites` | `Page<OrganizationInvite>` |
| `delete(InviteDeleteParams)` | `DELETE /v1/organizations/invites/{invite_id}` | `InviteDeleteResponse` |

Deleting an invite returns its own response type, `InviteDeleteResponse`, while creating or retrieving one returns the invite.

```rust
// params: InviteCreateParams; awaiting returns OrganizationInvite
client.organization().invites().create(params).await
```